"Why does the trace stop at our side of the request?" asks an engineer on a bike-share support tool. The Go service uses Claude to answer rider questions, a tracer provider is registered, and yet the Claude API's own spans never appear in the same trace. A look at the outgoing requests shows no `traceparent` header.

The cause is a default in OpenTelemetry for Go: it registers no propagator, the component that carries trace context in request headers. With none registered, the Anthropic Go SDK sends no `traceparent` header, and API spans cannot join the trace. Registering the tracer provider alone does not solve it. Add the propagator during setup:

```go
otel.SetTracerProvider(provider)
otel.SetTextMapPropagator(propagation.TraceContext{})

client := anthropic.NewClient()
```

The `propagation` name comes from the import `go.opentelemetry.io/otel/propagation`, and `otel` comes from `go.opentelemetry.io/otel`.